**Q: How does the FDE App plugin go from a pile of problems to deciding what to work on? And does it just recommend AI for every step?**

The "plan" component handles this, and AI is only some of what it can assign. According to the FDE App plugin's listing in the Claude marketplace, plan ranks a company's pains around "the one constraint", drafts a Roadmap, and turns approved candidates into Projects. The word "approved" is the listing's condition for a candidate to become a Project. The component also sorts each step into one of six categories: remove, code, decision model, LLM (large language model), agent, or person. LLM and agent are two of those six, so a step may instead be removed, handled by code or a decision model, or given to a person.